Q: Minimum Java setup for Claude's MCP connector? I assume it's just a `BetaMcpToolset`.

A: The toolset is only half of it. In the Claude API Java SDK, the MCP connector needs two calls on the same request: `.addMcpServer(...)` declares the server, and `.addTool(...)` adds a `BetaMcpToolset` that names the server through `mcpServerName(...)`. The connector is in beta, so send the request with `client.beta().messages()` and import `MessageCreateParams` and `BetaMcpToolset` from `com.anthropic.models.beta.messages`. That package also contains `BetaRequestMcpServerUrlDefinition`.

```java
.addMcpServer(...)
.addTool(BetaMcpToolset.builder().mcpServerName(...).build())
```